`subject_prefix` with a trailing `*` is unsafe in an Anthropic federation rule for Google Cloud tokens. A federation rule decides which identity tokens can be exchanged for Claude API access under Workload Identity Federation. Google's `sub` claim is an opaque numeric ID without a stable prefix, so the wildcard matches arbitrary service accounts across every Google Cloud project. Any of those accounts could then obtain a federated Anthropic token.